**Server-side auto mode classifier in Claude Code 2.1.278**

The server-side classifier became the default for auto mode in Claude Code 2.1.278, released September 19, 2026. The change applied to Claude API and Enterprise users, and to sessions on Bedrock, Vertex, Foundry and gateways. This classifier runs on the server and does not charge for classifier overhead. A fallback that is billed still existed after the release, and Claude Code was set to show a warning when a session fell back to it.